For the settings screen of a desktop writing app, a C# developer wants a dropdown filled with Claude models fetched from the Claude API. Her first attempt refuses to compile:

```csharp
await foreach (var m in client.Models.List()) { Console.WriteLine(m); }
```

In the Anthropic C# SDK, `client.Models.List()` returns a `Task<ModelListPage>`. That is a pending operation which produces one page of results, and it is not directly async-enumerable, so `await foreach` cannot loop over it. The working approach takes two steps. She awaits the task to get the page, then iterates over the page's `Items` with an ordinary `foreach`:

```csharp
var page = await client.Models.List();
foreach (var m in page.Items)
{
    Console.WriteLine(m);
}
```

Here `client` is an `AnthropicClient`. `Items` covers that single page; `await foreach (var m in page.Paginate())` goes through every page.